Taking a plugin off a Bundle as a quick test, with a plan to re-add it later, may not work out. Some removed plugins, including one that's limited to a group of members, can't be added again through the API, and organizations with restricted changes might be unable to re-add any. This limit applies to Claude Tag Bundles, which give Claude tools in Slack, when managed with the Claude Tag API (beta, Claude Enterprise only).